When a tunnel certificate was registered, when it expires and when it was archived are each reported by the Anthropic Terraform provider as an RFC 3339 datetime string. Two of these values can be null: a certificate that does not expire has a `null` expiry, and one still in the trusted set has a null archive time. In the items of the `anthropic_beta_tunnel_certificates` data source, the registration time is `created_at`, the expiry is `expires_at`, and the archive time is `archived_at`.

```hcl
data "anthropic_beta_tunnel_certificates" "certs" {
  tunnel_id        = "tnl_..."
  include_archived = true
}

output "archive_times" {
  value = data.anthropic_beta_tunnel_certificates.certs.items[*].archived_at
}
```